**Which Claude Desktop sessions send session details for review**

Provider review requests aren't limited to Auto mode sessions. With Auto mode allowed on an LLM gateway deployment, and once Claude Code's built-in safety check has ended (February 16, 2027), Claude Desktop 19.9903.1 or later asks for the review in three cases: a session runs in Auto mode, a Code session runs in **Plan** mode, or a session in another mode like **Manual** lets Claude act in a browser or the preview pane. Both the gateway and the provider receive details like folder paths and a user name with every such request, in the field named `safeguards`.